# Design note: captions for a settings dashboard built on the Compliance API

The dashboard displays values from GET `/v1/compliance/organizations/{organization_id}/settings`. Three settings cover a different scope than their names suggest, so each panel gets a caption.

**Models panel (`model_access`).** The data is the organization-wide access setting per model, so the panel is titled "Organization-wide model access" and not "Models members can use". Actual access also turns on a member's custom roles, on redeemed offers, and on efficient mode and the model router in unified Chat and Cowork. The caption names the clearest exception: with the model router turned on, members can use some models in Chat and Cowork at any effort level although the setting disables those models or limits their effort. It adds that other products and features can have comparable exceptions.

**Labels panel (`purview_blocked_sensitivity_labels`).** Rows show `label_id`, the ID in Microsoft Purview, next to `entra_tenant_id`, the Microsoft Entra tenant that owns the label. The list is the organization's own. It omits labels blocked for that tenant by other means, another organization's list for instance. The caption also warns that a row is not proof of blocking, because listed labels may not be blocked where label blocking is not available.

**Domains panel (`verified_domains`).** These domains are verified for the parent organization, and every organization under that parent returns the same list. The dashboard therefore shows the panel once, at parent level. The setting is returned only to API keys that are not restricted to a single organization, so with a restricted key the panel says "not available to this key" and avoids implying that no domains are verified.